**Listing, sending and streaming session events in Claude Managed Agents**

A client working with a session in the beta Claude Managed Agents API can do three things with events, and each has its own endpoint. To list a session's events, it calls `GET /v1/sessions/{session_id}/events`, named List Events. Sending events to the session means a `POST` to `/v1/sessions/{session_id}/events`, named Send Events. For a stream of events, the call is `GET /v1/sessions/{session_id}/events/stream`, named Stream Events. Together these three operations make up the session Events API.